**The password rules look read-only through the Stytch MCP Server. Correct?**

That's mistaken, because the server can both read and change the password strength configuration. `getPasswordStrengthConfig` reads it, and `setPasswordStrengthConfig` sets it. The write tool is easy to miss when scanning for names that begin with "update": the server's other tools for changing existing items use that verb, as in `updateRedirectURL` and `updateEmailTemplate`, whereas this one begins with "set." Both password tools belong to the Stytch MCP Server that the Stytch plugin in the Claude marketplace provides, which enables AI assistants to manage a Stytch Project programmatically.